Environments and sessions each have their own creation call in Claude Managed Agents, as laid out by the launch-your-agent skill:

```
POST /v1/environments
POST /v1/sessions
```

The environment holds packages and networking settings, which the skill keeps in `environment.json`. A session is what the skill uses when the founder wants on-demand runs, and it also uses a session for every eval run. The IDs are kept in a build-kit file called `IDS.env`.